`GET /v1/organizations/claude_tag/slack_channels` is the List Slack Channels endpoint of the Claude API's beta Claude Tag organization API. One request covers one Slack workspace and returns the Slack channels of that workspace that are set up. The results are sorted by the `created_at` timestamp with the newest channel first, so the most recently created entries open the first page. Channels that have not been set up are left out of the response.